**An orphaned result in the second response**

*Tracing tool here. Response two has a `web_fetch_tool_result` but no call in front of it. Is the Claude API dropping blocks?*

Nothing was dropped. The call, a `server_tool_use` block, was in response one. When Claude calls a server tool such as `web_fetch` in parallel with a client tool that your code runs, the call arrives first and the result arrives in a later response, after you have sent your `tool_result` blocks. The API does not repeat the `server_tool_use` block there.

Position therefore tells you nothing. The link is the ID: the result's `tool_use_id` equals the `id` of the call, for example `srvtoolu_01HxbWnMRmbWyMfUtJKC45rA`. Have your tracer remember each `server_tool_use` ID across responses and look it up when a result block shows up.